Maren maintains a small Claude Code plugin for her game studio. Her first automated checks work, but she now wants ones that layer on each other, remember things between steps and stay fast, and she wonders whether anyone has written such techniques down.

The "Advanced Hook Use Cases" reference does. It is the file `references/advanced.md` in the hook-development skill of the plugin-dev toolkit, in the anthropics/claude-plugins-official GitHub repository, at `plugins/plugin-dev/skills/hook-development/references/advanced.md`. Hooks are event-driven automation: scripts or prompts attached to events such as `PreToolUse` or `Stop`. The reference gathers advanced patterns for sophisticated automation workflows, among them multi-stage validation, conditional execution, hook chaining via state, dynamic configuration, context-aware prompt hooks, performance optimization and cross-event workflows. Maren can look up layering under multi-stage validation, memory between steps under hook chaining via state, and speed under performance optimization.